**New to this. Our Claude Code plugin zips live in a private registry that needs auth. How do I get Claude Code to log in when it downloads them?**

You supply the HTTP headers that Claude Code sends with the download. A plugin delivered as a zip uses an `archive` source, and you authenticate that download with a `headers` field. It can go in either of two places:

- **The marketplace's `url` source**, meaning the source the marketplace was registered from, for example an `extraKnownMarketplaces` entry.
- **The plugin's own entry** in `marketplace.json`, the marketplace's catalog file, placed beside `source`. This option needs Claude Code v2.1.238 or later.

When the credential is short-lived, set a `headersHelper` command in the same place instead of `headers`; that also requires v2.1.238 or later.